**How far back does Opus support for JSON schemas go?**

*Oldest and newest Claude Opus that can follow a schema? And the ones in between.*

The range starts at `claude-opus-4-5-20251101` and ends at `claude-opus-5-6`, with seven Opus models in total. The feature is structured outputs, in which you send a JSON schema with the request and Claude's response follows it.

Four of the supported models are 4.x versions: `claude-opus-4-5-20251101`, `claude-opus-4-6`, `claude-opus-4-7` and `claude-opus-4-8`. The remaining three are 5.x versions: `claude-opus-5`, `claude-opus-5-5` and `claude-opus-5-6`.

Only the Opus 4.5 ID in this group has a date suffix. With the Anthropic Python SDK, the chosen ID is the `model` value in a `client.messages.parse()` call.